The founder of a small meal-planning service pays the model bill herself and wants no surprise charges while her agents are consolidated. The single-agent-loop skill from Anthropic's anthropics/single-agent-loop-kit repository has Claude stop before any paid run that no earlier check-in covered and state its size: how many conversations, an estimate of the tokens, and what that estimate is based on. In practice that stop is the baseline, the score of the system as it is today.

From then on, the check-ins after the baseline and after each change name the next change with every eval run it needs and their estimates. A merge, or turning a subagent into a tool, needs one run: the new variant. A fold that produces a skill needs two: the new variant, and a check with and without the skill on that domain's tasks.